Hana maintains a dozen AI agents for a publishing company. She has found a better way to phrase instructions and also wants to add a new tool, and she dreads editing every agent by hand.

If her agents are modular, meaning assembled from reusable tool modules and centrally stored prompts, neither change should demand that. Anthropic's guide "Building effective AI agents" says modular agents can scale organically, particularly those built on frameworks like LangGraph or Mastra. A componentized architecture gives natural integration points as new AI capabilities emerge, so no system-wide refactoring is needed. Hana can integrate the new tool into the modular framework as one more component. For the improved prompting technique, she updates the central configuration, and the change rolls out across all of her agents.